An `ask` on a tool call event marks a call that a Claude Managed Agents session has paused for your decision. After a reconnect, such a call may show up only in the listed history. When it has neither a confirmation nor a result, it still needs `allow` or `deny`, exactly like a paused call from the live stream. In PHP SDK 1.0.0 or later, with `approve()` being a function you write (deny when unattended):

```php
use Anthropic\Beta\Sessions\Events\ManagedAgentsUserToolConfirmationEventParams;

$client->beta->sessions->events->send(
    $session->id,
    events: [
        ManagedAgentsUserToolConfirmationEventParams::with(
            result: approve($event) ? 'allow' : 'deny',
            toolUseID: $event->id,
        ),
    ],
);
```